Running a Claude Managed Agents deployment on a timetable takes two inputs in Terraform, a cron expression and a timezone, and yields two read-only values, the start time of the most recent scheduled run and a list of upcoming occurrences. The Anthropic Terraform provider calls the inputs `expression` and `timezone` and the outputs `last_run_at` and `upcoming_runs_at`. All four live in `cron`, the required attribute of the `schedule` block of `anthropic_beta_deployment`.

```terraform
schedule = {
  cron = {
    expression = "0 9 * * 1-5"
    timezone   = "UTC"
  }
}
```